97% of alerts in one company's critical alert channel had closed with no engineer stepping in since Claude Tag, Anthropic's beta Slack teammate, went live there, Anthropic reported in September 2026. Claude Tag handled incidents with a second agent named Zeus, and the reasoning and division of work of both were visible to everyone in the Slack channel. In the view of co-founder and CTO Saran Siva, this openness built trust and taught the team how to get the most value from the agents. The company was Insight Health.